For working with Filevine contacts from Claude, the listed tools named after addresses, email addresses, phones and projects are `get_fv_app_Contacts_addresses`, `get_fv_app_Contacts_emailaddresses`, `get_fv_app_Contacts_phones` and `get_fv_app_Contacts_projects`. Countries and primary languages appear in the names `get_fv_app_Contacts_Countries` and `get_fv_app_Contacts_PrimaryLanguages`, and the set also includes `get_fv_app_Contacts` and `get_fv_app_Contacts_2`. These contact tools belong to the Filevine API Connector in the Claude marketplace.